An operations manager at an event ticketing company is going through two planned functions for the company's agent. One shows a customer's seats and the other cancels a purchase. She wants to know whether they should be treated alike, or whether the cancellation needs a checkpoint before it runs.

The tool spec template in Anthropic's single-agent-loop-kit asks this of every tool. The line in `skill/templates/tool_spec.md` is:

```
**Changes something?** yes / no. If yes, it goes behind the harness's approval step.
```

The harness is the code that runs the agent and its tool calls. Showing seats changes nothing, so that spec gets a no. Canceling a purchase changes something, so its spec gets a yes and the tool goes behind the harness's approval step. The answer is recorded when the spec is filled in, before the tool's code is written.